A platform engineer inherits a Grafana instance and wants a script that lists every alarm the team has set up, then fixes or removes the outdated ones. The endpoint reference in the grafana-api skill (grafana plugin, `anthropics/claude-tag-plugins`) points to the provisioning API, which offers full create, read, update and delete on Grafana-managed alert rule definitions:

```
GET    /api/v1/provisioning/alert-rules         # all rules
POST   /api/v1/provisioning/alert-rules         # create a rule
GET    /api/v1/provisioning/alert-rules/{uid}   # one rule
PUT    /api/v1/provisioning/alert-rules/{uid}   # update
DELETE /api/v1/provisioning/alert-rules/{uid}   # delete
```

Requests go to `${GRAFANA_URL}` with the header `Authorization: Bearer ${GRAFANA_TOKEN}`. These endpoints cover definitions only and do not include live state. To see whether a rule is firing, the engineer needs the separate read-only endpoint `GET /api/prometheus/grafana/api/v1/rules`.